At a public library system, staff share Windows workstations across shifts. Aisha, the administrator, had planned to ask each employee to install Claude Desktop under their own login for Claude for Government.

The Claude Desktop `.msix` package should be installed machine-wide, and she has two ways to do that. The first is to let a management system, such as Intune or Configuration Manager, provision the package for all users from the system account. The second is to provision it herself from an elevated PowerShell session, using `Add-AppxProvisionedPackage` or the equivalent DISM command; doing so takes a local administrator. Her original plan would not have worked for employees who are standard users, since the package registers a Windows service used by Cowork, the app's agentic workspace, and a standard user's install fails.